An `attribution` object in Claude Code's settings.json can treat each part of the attribution differently. In the example below, `commit` replaces the text that Claude Code adds to git commits, the empty `pr` string removes the attribution from pull request descriptions, and `sessionUrl` set to `false` drops the session link.

```json
{
  "attribution": {
    "commit": "Generated with AI\n\nCo-Authored-By: AI <ai@example.com>",
    "pr": "",
    "sessionUrl": false
  }
}
```